Why do some agents earn more responsibility while others never move past simple tasks? One answer is that the trusted ones are modular, expose how they reach decisions, and bring in humans where judgment is needed. Since a team needs time and experience to build those qualities, beginning with small projects is important. Anthropic makes this argument in its article "Building AI agents for startups".